**Q: Someone on my team insists every Anthropic SDK ships the tool runner, so our Rust service just needs to switch it to streaming. True?**

That's mistaken on the first point, which settles the second. The Rust SDK doesn't have a tool runner, so there is no streaming version of it to enable. The tool runner, a beta helper that automatically runs tools when Claude calls them and manages conversation state, is available in the Python, TypeScript, C#, Go, Java, PHP and Ruby SDKs.

For Rust, use the manual tool-use loop instead. In the manual loop your own code handles Claude's tool calls, returns the tool results and manages the conversation, which is the work the runner automates in the other languages.